Newly responsible for her team's Claude Code settings, Aisha opens the file and finds the word `hooks` twice, one nested inside the other. Every entry she sees runs a shell script, and she wonders whether scripts are the only option.

The inner array lists hook handlers. Each object in it is the thing that runs when the matcher, the filter above it, matches:

```json
{
  "hooks": {
    "PostToolUse": [
      {
        "matcher": "Edit|Write",
        "hooks": [
          { "type": "command", "command": "/path/to/lint-check.sh" }
        ]
      }
    ]
  }
}
```

The required `type` field takes one of five values. `"command"` runs a shell command, `"http"` posts the event's JSON to a URL, `"mcp_tool"` calls a tool on a configured MCP server, `"prompt"` asks a Claude model for a single-turn evaluation, and `"agent"` spawns a subagent to verify conditions. Agent hooks are experimental and may change.